A Go developer building a freight-tracking assistant has a tool that returns long shipment histories to Claude. She searches the runner for a callback where she could flag the wrapped result for caching, and finds none.

No such hook exists. In the Claude Go SDK's tool runner, a beta helper that runs tools and sends their output back to Claude, the outer `tool_result` block (the wrapper around a tool's output) cannot currently have its `cache_control` set. Prompt caching is still reachable one level down. The handler function returns the content that goes inside the wrapper, and that inner block accepts the cache setting.

She therefore changes the handler itself, adding this field to the `anthropic.BetaTextBlockParam` that carries the shipment history:

```go
CacheControl: anthropic.NewBetaCacheControlEphemeralParam(),
```

The runner setup needs no change.